Paths in a claude-api skill eval trace start from the flow root (`.claude/hillclimb/<flow>/`), under both the full and the lite report. So when a Claude app writes an HTML file for case 3 of the `baseline` variant, the runner saves it in that variant's directory and records the path beginning with `baseline/`:

```json
{"role":"assistant","content":"...","attachments":[{"kind":"html","ref":"baseline/out/case_3.html"}]}
```

The path sits in the `ref` field of an entry in the assistant turn's `attachments` array.